`timeout_ms` is an optional numeric input of the `bash` tool in the `agent_toolset_20260401` toolset of Anthropic's beta Managed Agents API. It sets a timeout for that single call, measured in milliseconds, and its minimum value is 0. When the field is omitted or set to zero, the call uses the runner-wide tool timeout.

```json
{
  "command": "ls",
  "timeout_ms": 30000
}
```